After each field season, a geology lab coordinator has piles of new site notes to put away, sort into folders and label. She has heard that Claude can be connected to the lab's file store and asks whether that is only for looking things up, or whether it also helps with putting material in order. The lab uses Egnyte.

The Egnyte MCP server in the Claude marketplace goes beyond reading. Its tools, the named operations that AI agents can call, include six for uploading and organizing content. For adding files there are `upload_file` and `get_upload_url`, and for folders there is `create_folder`. Metadata, the descriptive information attached to a file, is covered by `set_file_metadata` and `list_metadata_namespaces`. The sixth is `list_projects`. All six appear among the 24 tools shown at claude.com/marketplace/plugins/egnyte, the page that carries the "Add to Claude" button.